A tutoring app merges past activity with the live feed whenever a student's connection comes back. The developer finds an odd bug: a question the student typed just before reconnecting appears as waiting, and the live update for it never shows. The merge code had recorded its ID too early and filtered out the later copy.

In Claude Managed Agents, a session's event history can include events that are still queued. These have no `processed_at` value, and the stream sends them once they are processed. The merge should skip them and leave their IDs out of the set used for deduplication. With the Python SDK's beta methods:

```python
stream = client.beta.sessions.events.stream(session_id=session_id)
history = client.beta.sessions.events.list(session_id=session_id)

seen = set()
for ev in history:
    if not ev.processed_at:
        continue  # still queued
    seen.add(ev.id)
```

Because the queued event's ID is absent from `seen`, it passes the duplicate check when the stream delivers it.